Scientists sometimes assume they must write to Anthropic, or be approved for its AI for Science Program, before they can call Claude models through the API. Neither step is required. A researcher who wants to begin today can do so right away, whether or not an application for the program's free credits has been submitted or accepted. The way to get that immediate API access is to create a Claude Console account.